**System prompt line for conservative triggering**

"Use your judgment about whether to call a tool or respond directly." is an example of a system prompt instruction that keeps tool triggering conservative in the Claude API. Triggering here means the decision that a model such as Claude Opus 5.6 makes, under the default `tool_choice` of `{"type": "auto"}`, to call a tool instead of answering on its own. The line steers in the opposite direction from instructions that tell Claude to investigate with tools first.